Locating a skill, file, session or message batch in the Claude Console means knowing which workspace to view. The Workspaces page (`platform.claude.com/settings/workspaces`) turns a workspace ID into a name, and choosing that workspace in the picker on a page like Files (`platform.claude.com/files`) is how you find the resources. The ID that starts this lookup comes from the Claude API request itself, in the `anthropic-workspace-id` header of its response.